Session, Topic, Signature and MediaStream are the four key concepts of the Zoom Video SDK as listed by the `build-zoom-video-sdk-app` skill in the partner-built Zoom plugin for Claude. A Session is a video session, which is not a Zoom meeting. The Topic is the session identifier, and it can be any string the developer chooses. The Signature is a JWT used for authorization. The MediaStream provides control of the audio and video stream.